**`allValidatedExchanges` in the TRES MCP**

`allValidatedExchanges`, a field under `ledgerFilters` in the GraphQL API of the TRES MCP (the TRES Finance connection that the tres-wallets-upload skill requires), returns the authoritative list of exchanges that Tres Finance supports. The skill, part of the TRES Finance plugin for Claude Code, queries it like this:

```graphql
query GetAllValidatedExchanges {
  ledgerFilters {
    allValidatedExchanges {
      id
      displayName
    }
  }
}
```

The skill notes 47 exchanges as of its writing, but instructs Claude to fetch the list live every time and never hardcode it.